**Why `gh pr` and `gh issue` return 403 in a Claude Code cloud session**

Running `gh pr` or `gh issue` in an Anthropic-hosted Claude Code cloud session produces a 403, because those `gh` subcommands use GraphQL. The error text begins `GitHub GraphQL is not available from Claude Code sessions` and points to the REST alternative, `gh api repos/{owner}/{repo}/...`. Direct calls to GitHub's GraphQL endpoint are refused with an identical status and message. This is the GraphQL restriction of the GitHub proxy, through which the session's GitHub operations travel.